### Who decides how long Claude reasons?

*I expected to write a classifier that sorts incoming questions into easy and hard and gives each group a token allowance for reasoning. Is that still my job on the Claude API?*

With adaptive thinking it isn't, because you set no token budget at all. Send `thinking` as `{"type": "adaptive"}` in the Messages API request, and Claude determines, one request at a time, whether to think and for how long. Hard requests receive the reasoning that they need, while routine ones stay fast. Traffic that mixes the two is a good fit, and so is agent work, where one step may call for reasoning and the next may not. You can still influence the outcome through the effort level and through your prompt.